**Q: Before I add Finance Toolkit to Claude, can you give me the exact tool names? I heard there are about two dozen.**

Two dozen is exactly right. The Finance Toolkit plugin's listing in the Claude marketplace shows 24 tools. In the order listed, the first nine are `efficiency`, `liquidity`, `profitability`, `solvency`, `valuation`, `breadth`, `momentum`, `overlap` and `volatility`. They are followed by `models`, `performance`, `risk`, `options`, `government`, `macroeconomics`, `environment`, `jobs`, `rates` and `fixed_income`. The list continues with `discovery` and `market_data`, and it ends with three tools whose names begin with "search": `search_categories`, `search_by_category` and `search_metrics`.